**Q: I've been told to be careful with `acceptEdits` when using Claude Code in PyCharm. Would auto mode solve that, or what precautions make sense?**

Auto mode doesn't remove the concern. Both `acceptEdits` and auto mode approve most edits inside your working directory without asking, with protected paths as the exception. In a JetBrains IDE, consider using Manual mode for edits instead. The underlying risk is that, in `acceptEdits` mode, Claude Code may be able to change IDE configuration files that the IDE executes automatically.

Two more habits help. Take extra care that Claude is used only with prompts you trust, and stay aware of which files Claude Code has access to modify.